Kicking a participant or handing someone the host role in the Zoom Video SDK for Windows requires a user object as the argument. The local user is available from `sdk->getSessionInfo()->getMyself()`, and the remote users are available from `sdk->getSessionInfo()->getRemoteUsers()`. With a `user` in hand, `sdk->getUserHelper()->removeUser(user)` kicks that person and `sdk->getUserHelper()->makeHost(user)` makes that person host. Both actions belong to the helper returned by `getUserHelper()`.